# Exercise: predict the result of changing this Python request

The request below uses mid-conversation tool changes (beta, Claude Messages API, Python SDK) to withdraw a tool after the first user turn.

```python
client = anthropic.Anthropic()

response = client.beta.messages.create(
    model="claude-opus-5-6",
    max_tokens=1024,
    betas=["inline-tools-2026-09-15"],
    tools=[{
        "name": "get_weather",
        "description": "Get the current weather for a location.",
        "input_schema": {
            "type": "object",
            "properties": {"location": {"type": "string"}},
            "required": ["location"],
        },
    }],
    messages=[
        {"role": "user", "content": "Say OK."},
        {
            "role": "system",
            "content": [{
                "type": "tool_removal",
                "tool": {"type": "tool_reference", "name": "get_weather"},
            }],
        },
    ],
)
```

**1. Run as written.** The tool is withdrawn from the system message onward. Since the block names it and `tools` is untouched, prior turns stay byte-identical and the prompt cache keeps hitting.

**2. The reference says `get_forecast`.** No such name is declared in `tools`, so the result is a 400 error. On the Claude API, `error.details.error_code` reads `tool_reference_unresolved`.

**3. The declaration gains `defer_loading: true` and the block becomes `tool_addition`.** The tool is now withheld at the start and offered from the system message onward. Without that setting, declared tools are offered from the beginning.

**4. The system message directly follows a paused turn.** That position is not allowed. The usual placement rules for mid-conversation system messages apply as well.

**5. A `text` block joins the `content` array.** This is valid, as tool change blocks may appear alone or with text.

**6. The app moves to Amazon Bedrock.** `inline-tools-2026-09-15` covers the Claude API, Claude Platform on AWS, Microsoft Foundry and Claude Models on Google Cloud (Anthropic managed). Bedrock needs `mid-conversation-tool-changes-2026-07-01`, which covers those four plus Bedrock and Claude Models on Google Cloud (Google managed).